A theater's box-office agent exchanges tickets, finds adjacent seats and emails confirmations. The manager wants it quicker, and the developer's first idea is to swap in a smaller Claude model and call the job done.

The idea has a basis: a smaller model usually has a shorter time to first token (TTFT), the wait before the first token arrives, and a higher output speed. A faster model isn't automatically a faster task, though. If the smaller model writes several times as many tokens for the same exchange, or takes more calls to find the seats, it can give the speed back.

The developer should treat the smaller model as a candidate and test it. Run it and the current model on an eval of ticket exchanges, then compare seconds per completed task, with output tokens per task shown beside the timing.